A roofing contractor's estimating app bundles its pricing procedure with a script that looks up shingle prices on a supplier's website and pulls in a parsing library on first run. The developer wants Claude to run that procedure from the app's Claude API backend.

Packaging it as an Agent Skill, a directory of instructions and scripts, is the right move, but two things need attention. First, the request must include the code execution tool, because Skills on the Claude API run inside that tool's container. The requirement holds for pre-built and custom Skills alike. Second, the container is a sandbox without network access, and packages cannot be installed at runtime. The website lookup and the first-run install would both fail there. Prices can instead ship as a reference file bundled in the Skill, and the script has to work without installing anything.